# Questions and answers: auditing Claude Code settings right after the unified HIPAA configuration is applied

The unified HIPAA configuration is a Claude Enterprise organization setting for organizations that handle protected health information and have a Business Associate Agreement (BAA) with Anthropic. These answers cover what to inspect once the Primary Owner has applied it.

**Are the cloud features all off now?**
Not necessarily. Applying can switch off cloud sessions, cloud scheduled tasks, and Remote Control, but a feature that was already on and available to members can stay on. Look at each of the three toggles and turn off any that your policies don't permit.

**Where are those toggles?**
Two of them, **Cloud sessions** and **Remote Control**, are at **Organization settings > Claude Code**. The third, **Scheduled tasks**, is at **Organization settings > Capabilities > Automation**.

**Is network egress off?**
It turns off with one exception: it can stay on when an Owner accepted its terms and a record of that acceptance exists. In that case, review the rows under **Allow network egress** at **Organization settings > Capabilities**, then change the ones you no longer want or turn the setting off.

**What uses those rows?**
Sessions in personal environments use them, and so does code execution in chat and Cowork.

**Does applying the configuration end work that is already running?**
No. A session or scheduled run that started before the configuration was applied, or just after, isn't stopped. It can keep its earlier network access, so it may not reflect what the settings pages now show.